**Q: What does the "Verified" label on Adspirer Marketing Analytics mean, and where is the plugin filed?**

"Verified" is the developer tier shown for Adspirer Marketing Analytics in the Claude marketplace. Verified plugins come from developers whose identity Anthropic has verified, and in this case the developer is Adspirer. The label therefore describes who made the plugin. For browsing purposes, the plugin appears under three marketplace categories: Marketing, APIs and Websites. It is a read-only marketing and advertising analytics plugin that runs through Adspirer's hosted Analytics MCP server.